# Four mistaken assumptions about Claude Managed Agents in Java

Each claim below sounds plausible to a developer new to the beta Managed Agents API in the Anthropic Java SDK (`client.beta()`), and each one is wrong.

**"The token for an MCP server goes next to its URL on the agent."** It does not. An agent (the persistent object that holds model, system prompt and tools) declares an MCP server by name and URL only, with no authentication. Credentials are stored in a vault, and the session, which runs against an existing agent, attaches the vault or vaults holding credentials for those server URLs.

**"A webhook body can be parsed and written back out before verification."** The value given to `UnwrapWebhookParams.builder().body(rawBody)` has to be the request body as it arrived. A version rebuilt from a parsed object is a re-serialized body and must not be passed to `client.beta().webhooks().unwrap(...)`.

**"Archiving an environment stops whatever is using it."** Archiving turns the environment read-only, and the sessions that already exist carry on.

**"Deleting an environment always works, like deleting any record."** Deletion has a precondition: it is possible only if no sessions reference the environment. Sessions have a delete call of their own, which takes the session's ID.

The three lifecycle calls look alike in code, so the comments matter:

```java
// Read-only afterwards; existing sessions continue
client.beta().environments().archive(environment.id());

// Only if no sessions reference the environment
client.beta().environments().delete(environment.id());

// Removes one session
client.beta().sessions().delete(session.id());
```

The last line is on `sessions()` rather than `environments()`, and its argument is `session.id()`.